Hana, a mobile developer, set up a guard in Claude Code for her app-store publishing skill. It triggers whenever Claude decides to use the skill, but when a teammate types the skill's name with a slash, the guard stays silent and the skill goes ahead.

Her guard is a `PreToolUse` hook matching the `Skill` tool. `PreToolUse` hooks run on tool calls, so this one fires only when Claude itself calls that tool. Typing `/skillname` directly takes a different path that bypasses `PreToolUse`.

The event for that direct path is `UserPromptExpansion`, which runs when a user-typed command expands into a prompt, before it reaches Claude. Hana should keep her `PreToolUse` hook for the cases Claude starts and add a `UserPromptExpansion` hook, matched on the command's name, for the cases people type. That hook can return `decision: "block"` to stop the expansion.